An engineer is choosing a language model for a tool that reads long company documents. Two worries dominate her notes: the model might invent details, and it might not fit all the material at once. She wants to hear from a team that compared options.

Tome ran such a comparison for its AI sales assistant. In Anthropic's case study, Ves Stoyanov, Head of AI at Tome, said: "When we compared Claude to other models for generating sales strategies, Claude consistently delivered better results." On invented details, he said Claude "was better at citing specific information from the source documents instead of making things up." On volume, he said Claude could handle more input data through its longer context window, the amount of text a model can take in at one time. These are Tome's findings for its sales use case.